**Self-test: predict what Claude Sonnet 5.6 does with each request**

Every item describes a Messages API request sent to `claude-sonnet-5-6`. Decide on the outcome, then read the answer.

**1. The request comes from a Claude Sonnet 4.6 project and has no `thinking` field.**
It is accepted without an error, and it runs with thinking. On Claude Sonnet 4.6, Claude Sonnet 4.5, Claude Sonnet 4 and Claude Haiku 4.5, that omission meant no thinking, so the behavior shifts silently.

**2. It sends `thinking={"type": "disabled"}`.**
The result is a 400 `invalid_request_error`:

```text
"thinking.type.disabled" is not supported for this model. Use "thinking.type.adaptive" and to minimize thinking, set "output_config.effort" to "low".
```

Code from Claude Sonnet 5, 4.6, 4.5 and 4 or Claude Haiku 5.5 and 4.5 hits this message. The Claude Sonnet 5.5 value `"between_tools"` is rejected in the same manner.

**3. It asks for a fixed thinking budget.**
Budgets are not available. Adaptive thinking, which leaves the timing and amount of thinking to the model, is the one mode that Claude Sonnet 5.6 accepts. Send `thinking: {"type": "adaptive"}` or drop the field (`Thinking` in C# and Go).

**4. Tool choice is `any`.**
A 400 error can follow. Both `any` and `tool` force tool use and must give way to an alternative to forced tool use. The permitted values are `auto` and `none`.

**5. It includes `top_k` but neither `temperature` nor `top_p`.**
One is enough to break the rule. All three sampling parameters have to be left out.

**6. The last entry in `messages` is an assistant turn containing the first words of the desired reply.**
This is a prefill, and it can also return a 400 error. The C# and Go SDKs spell the field `Messages`.